**Moving a Go application to a new Claude API version**

*We keep up with every minor and patch release of the Anthropic Go SDK, so I figured we'd roll onto new Claude API versions automatically. Is that how it works?*

It doesn't work that way. The Anthropic Go SDK ties the API version to its own major version: requests use the Claude API version that was current when that major version came out. Minor and patch releases stay within the same major version, so you move to a new API version by upgrading to a new major version of the SDK. To move to API version `2026-10-21`, for instance, upgrade to major version 2:

```bash
go get github.com/anthropics/anthropic-sdk-go/v2
```

Anthropic's guide "Migrating to API version 2026-10-21" explains how to upgrade.